# Troubleshooting: a Managed Agents agent got worse after a prompt update

**Symptom.** After a call to `client.beta.agents.update` in the Anthropic Python SDK changed the system prompt, the agent handles some category of requests less accurately than before.

**Background.** In Managed Agents, an update does not overwrite the prompt. It adds a new immutable version under the same agent ID, and a session can be pinned, meaning told exactly which version to run.

**1. See which versions exist.**

```python
versions = client.beta.agents.versions.list(AGENT_ID)
```

This call returns every version of the agent.

**2. Point callers at the last good version.** The older version never left the server, so nothing has to be rebuilt or deployed. Callers pass its number when they create a session:

```python
session = client.beta.sessions.create(
    agent={"type": "agent", "id": AGENT_ID, "version": 1},
    environment_id=ENV_ID,
)
```

A caller that passes the plain string `agent=AGENT_ID` gets the latest version, which is still the regressed one, so it needs this explicit form.

**3. Check that the rollback worked.** Rerun the affected cases against the old version. In the Claude Cookbook prompt versioning tutorial of April 7, 2026, whose triage agent defaulted to `claude-sonnet-5-5`, the billing tickets were rerun on version 1 and came back at 4/5 correct, the same score as before the update.

**4. Keep working on the bad version if it is useful.** A rollback leaves v2 on the server. The team can continue to iterate on it while production runs v1, or send it a small slice of traffic as a canary, a limited live trial.

**5. Ship the fix as a new version.** Create v3 with the corrected prompt, then evaluate and promote it by the same process as any other version before production is pointed at it.